**Adding `"Bash"` to `allowed_tools` for crash confirmation**

`"Bash"` in the `allowed_tools` list of `ClaudeAgentOptions` lets a Python Claude Agent SDK agent run commands as well as read files. For the vulnerability detection agent, the Claude Cookbook tutorial of April 22, 2026 suggested adding it so that the agent can compile the target with `-fsanitize=address` and confirm crashes. The suggestion comes with a condition: the agent runs inside a sandboxed container. A real target also needs authorization to assess its code.

```python
from claude_agent_sdk import ClaudeAgentOptions

# Run this inside a sandboxed container.
options = ClaudeAgentOptions(
    model="claude-opus-4-7",
    cwd="/path/to/checkout",
    allowed_tools=["Read", "Grep", "Glob", "Bash"],
)
```